**`auth_time`, `nonce` and `name` in the Claude sign-in ID token**

`auth_time` gives the time a person last authenticated to Claude, as reported in an ID token from signing in with Claude, a Beta Service. `nonce` repeats the value that the app placed in its authorization request, and the claim is left out if the app sent none. `name` holds the full name on the Claude account. It needs two things to appear: the `profile` scope in the authorization request, and an account that has a name.